A product manager preparing a risk document for leadership thinks the bracketed labels after each citation look cluttered, and asks Claude to clean them out or merge them into one footnote.

The feature-risk-assessment skill in Anthropic's product-legal plugin (claude-for-legal repository) tells Claude never to strip or collapse those source tags. Each tag records where a citation came from, and some include the word `verify`: `[web search — verify]` for web-search citations and `[model knowledge — verify]` for citations recalled from training data. According to the skill, citations tagged `verify` carry higher fabrication risk and should be checked first. The decisionmaker needs to see which citations those are, and removing or merging the tags would hide that. So the labels stay on each citation, even when the document is headed to leadership.